**Two settings that keep simulator tools off regardless of the sandbox exception**

Claude's simulator tools in Claude Code Desktop (macOS, iOS Simulator pane in public beta) remain off as long as either of these is in place: `disableMobileSimulatorTools` set to `true`, or the `allowedWorkspaceFolders` policy set on the Mac, which has this effect on Claude Desktop v5.1231.0 or later. Removing the one you set, or both if you set both, is necessary. The key that restores the tools under a required sandbox, `allowMobileSimulatorToolsOutsideSandbox`, can't outweigh either of them.